Event delta previews in Claude Managed Agents (beta) have a narrow scope: one thread, and text only. A stream connection that opts in receives incremental assistant text for the session thread it is reading and for no other thread. The session-level stream previews the primary thread, while a subagent's text is previewed on that subagent's own thread stream. Tool use, tool results and MCP results are never previewed on any connection.